**The PandaDoc Plugin for Claude: An Overview**

PandaDoc is one of the plugins in the Claude marketplace, listed at claude.com/marketplace/plugins/pandadoc. According to that listing, the plugin lets a person create proposals, quotes, contracts and NDAs (non-disclosure agreements) from their AI assistant, send those documents out for e-signature, which the listing also calls eSign, and track who has signed.

The listing describes two main parts. One is the official PandaDoc MCP (Model Context Protocol) server. The other is a set of ready-made skills, each a packaged routine for one kind of task, which the listing says cover NDAs, quotes, approvals, follow-ups, renewals and contract registers.

Seven skills are named under "What's included", and every name begins with `pandadoc-`:

1. `pandadoc-contract-register`
2. `pandadoc-documentation`
3. `pandadoc-engagement-tracker`
4. `pandadoc-followup-list`
5. `pandadoc-html-design`
6. `pandadoc-renewal-radar`
7. `pandadoc-signing-velocity`

These seven can be grouped by the stage of a document's life that they address. The HTML design skill deals with producing a document or template. The engagement tracker, the follow-up list and the signing velocity report concern the signing process. The contract register and the renewal radar work on contracts that have already been signed. The documentation skill stands apart, because it answers questions about PandaDoc itself.

Alongside the skills, the listing shows one more component, named `SessionStart`, whose description is "Runs when a session starts".